Each semester, a coding bootcamp opens a fresh Claude project area for every cohort, enrolls the instructors and retires last term's areas. A staff member does it all by hand and wants a script. Her first attempt uses the key from one cohort's area and gets nowhere.

These areas are workspaces. Workspaces and organization members are managed at the organization level through the Admin API, which can create, list and archive workspaces and add, update or remove their members. Keys scoped to a single workspace, including workspace keys, don't work for these endpoints. A Console Admin API key does, as does an access token with the `org:admin` scope.

With the Admin API key in `ANTHROPIC_API_KEY`, the Python SDK call is:

```python
import anthropic

client = anthropic.Anthropic()

workspace = client.organization.workspaces.create(name="Spring cohort")
print(f"id: {workspace.id}")
```

Archiving last term's workspaces can't be undone.